`MCPOAuthValidate`, `McpOAuthValidate`, `mcpOAuthValidate` and `mcp_oauth_validate` are four spellings of one SDK method in Claude Managed Agents (beta). The method validates an MCP OAuth credential stored in a vault, the per-user collection of credentials. Go uses `MCPOAuthValidate`, C# uses `McpOAuthValidate`, TypeScript, Java and PHP share `mcpOAuthValidate`, and Python and Rust use `mcp_oauth_validate`. The Go and C# calls differ only in the capitalization of the prefix:

```
client.Beta.Vaults.Credentials.MCPOAuthValidate(...)   // Go
client.Beta.Vaults.Credentials.McpOAuthValidate(...)   // C#
```